# Symptom table: surprises when a session starts a workflow run

In Claude Managed Agents (beta), the primary thread's agent can write a program called a workflow, which the server runs. The run creates session threads. The entries below cover what a client meets when it handles those threads like ordinary subagent threads. "Primary stream" means `/v1/sessions/{session_id}/events/stream`.

| Symptom | Explanation | What to do |
| --- | --- | --- |
| New threads appear, and it is unclear which run owns them. | Each run thread's `session.thread_created` on the primary stream includes the run's `workflow_run_id`. | Group by that field. The running, idle and terminated events of each thread, plus `workflow_run.*` events, arrive on the same stream. |
| The prompt for a thread never shows on the primary stream. | The prompt stays on the run thread's own stream, as its first `agent.thread_message_received`. | Read that thread's events. |
| The prompt has no sender name. | The API leaves `from_agent_name` unset. `from_session_thread_id` holds the primary thread's ID. | Do not require a name. |
| Extracting values from the prompt is unreliable. | The workflow wrote the text, and the API does not guarantee it. | Remove the parser. |
| A run thread's tool call waits on the client. | The server cross-posts such calls to the primary stream, as it does for any child thread. | Answer it with the existing handler. |
| The value the thread returned cannot be found. | No event records the result given back to the workflow. | Use `session.thread_status_terminated` on the primary stream as the signal that the thread is done. |
| The thread cannot be archived. | Clients cannot archive a run's threads while the run is open. | Drop the call; the server archives them itself. |